Submitters appeal rejections and regulators ask about them, so a moderation system must be able to explain why it turned content down. Identical submissions must also receive the same answer. Policies do not stay fixed either: a new category of scam or a new state regulation alters them, and enforcement has to follow such changes safely. Explainability, consistency and safe change are the three review constraints set out in Anthropic's content moderation cookbook, "Content policy enforcement with Claude".